The value `"browser"` shows up twice for every action in an exchange with Claude's browser use tool: once in Claude's request and once in your application's reply. The request is a `tool_use` block whose `name` picks the specific member tool, such as `navigate` or `read_page`. The reply is a `tool_result` that repeats the label:

```json
{
  "type": "tool_result",
  "tool_use_id": "toolu_01UvHU5cDyTZ2vXKf5wCkPqR",
  "toolset_name": "browser",
  "content": [
    { "type": "text", "text": "link \"Getting started\" [ref_2]" }
  ]
}
```

On both sides of the Messages API exchange, the field holding that label is `toolset_name`.